Once the support chatbot works, what comes next? A strategy associate at a fintech firm is building a roadmap slide and wants to see where an early adopter said it was heading. Anthropic's case study on Coinbase, the cryptocurrency exchange that uses Claude in its support systems, listed four future plans. Coinbase intended to expand personalized support enriched with customer data, apply AI across more business functions, develop custom fine-tuned models for specialized tasks, and explore AI applications in crypto trading, security, and product development. These were plans at the time of the case study, so the associate should label them as stated intentions and keep them apart from the systems Coinbase had already deployed.